**If I spread 120 file attachments over several messages when starting a Claude Managed Agents session, does that get around the document cap?**

No, because the cap is counted across the whole list rather than per message. In Claude Managed Agents (beta), a session create request can carry `initial_events`, a list of events sent at creation. When that list contains more than 100 file-sourced `document` content blocks in total, the request is rejected with a 400 status. Three messages with 40 such blocks each add up to 120 and fail.

A second size limit applies to the request itself: a body over 32 MB returns a 413 status. The status code helps tell the two apart, with 413 pointing to body size and 400 to document count or another rule, such as a `user.define_outcome` event without a `rubric`.